A retailer's Java backend feeds an employee portal, and the team wants the portal to show who has a seat in the company's Anthropic organization. The developer needs to know how to pass options to the call and how to read past the first batch of people.

Both answers come from how the Java SDK wraps Claude Platform's Admin API, the organization-management API included in SDK releases from August 26, 2026 on. Parameters are built with builders from `com.anthropic.models.beta.organization.*`, and `.autoPager()` fetches later pages during iteration.

```java
var params = UserListParams.builder().limit(10).build();
for (var user : client.beta().organization().users().list(params).autoPager()) {
    /* ... */
}
```

Each step in the accessor chain is a method call in Java, so it reads `client.beta().organization().users()`. The portal gets its members from this one loop with no paging code of its own.